**Do I need to read all of Anthropic's "Complete Guide to Building Skills for Claude," or can I skip to the parts that fit my project?**

You can choose what's relevant, since the guide lays out two paths. If you're building a standalone skill (a folder of instructions that teaches Claude a task or workflow), focus on Fundamentals, Planning and Design, and categories 1-2. If you're enhancing an MCP integration instead, the "Skills + MCP" section and category 3 are the parts meant for you. Both paths share the same technical requirements.